**Q: Claude Science code on my connected server can't download from a site I need. How do I unblock it, and will I always get a confirmation?**

On a machine you connected, the sandbox limits which sites code can reach. When code in it can't get to a site, ask Claude to allow that site. If the machine's admin limits sites, or Claude Science uses your organization's proxy, request the permitted sites one at a time.

You won't always be asked to confirm. Claude can allow sites without checking with you in two cases: when the chat is in **Auto** mode, and when you chose **Always allow** for an earlier site.